A support lead at a language school had test results for each learner's camera, microphone and connection, but no rule for acting on them. Should a learner with poor results still be let into class?

In the Zoom plugin for Claude, the "Probe SDK Preflight Readiness Gate" use case handles this with a readiness policy, the step that turns Zoom Probe SDK diagnostics into a decision. The policy is applied after the device diagnostics and the network probe have run and the final report is collected. It has three outcomes: `allow`, `warn` and `block`. At the same step, the application presents next steps.

The outcome controls entry, because the meeting or session launches only when the policy permits. The support lead asked her developers to sort every learner's report into one of the three outcomes and to make the class launch depend on it.